**Fields that say less, or more, than they seem to in the Spend Limits API**

Four values in the Claude Enterprise Spend Limits API invite a quick reading that turns out wrong.

*`scope.type` is `user`, so the member must have a personal override.* Not necessarily. On a row from `GET /v1/organizations/spend_limits/effective`, the origin of the limit is in `source`:

```json
{
  "scope": { "type": "user", "user_id": "user_01AbCdEfGh" },
  "currency": "USD",
  "period": "monthly",
  "source": { "type": "seat_tier", "seat_tier": "enterprise_standard" },
  "spend_limit_id": "spl_01XyZaBcDeFgHiJkLmNoPq"
}
```

This excerpt describes a member whose limit comes from the seat tier. The full row also has an `actor` of type `user_actor`, with `user_id`, `name`, `email_address` and `deleted`.

*The scope alone identifies a limit.* It takes the pair `(scope, period)`, where `period` is the recurring window in which the limit is enforced and after which spend resets.

*Zero and null both mean "no limit".* On an effective row they are opposites. `"0"` confines the member to the plan's included usage, and `null` means unlimited. This Python SDK loop substitutes a label for the null case:

```python
client = anthropic.Anthropic()

for effective_limit in client.beta.organization.spend_limits.effective.list(limit=20):
    scope = effective_limit.scope
    if scope.type == "user":
        print(scope.user_id, effective_limit.amount or "unlimited")
```

*`approved` means an admin explicitly approved.* On a spend limit increase request, which is a member's ask for a higher limit, that is one of three possibilities. The status also appears when another admin action raised the member's limit, or when Anthropic support raised a spend limit on the organization's behalf. `denied` is narrower: an admin declined.